The Compliance API can read Security posture attestations but has no ability to make them. An attestation is a recorded statement, from a person, of how the organization stands on one of Anthropic's recommended security controls. Creating one is done on the Security posture page in claude.ai Organization settings, by someone who is allowed to attest.